Claude in Chrome, whose side panel runs a Claude Cowork session, is illustrated by Anthropic with a budget spreadsheet that needs invoices from several vendor portals. The user asks the browser extension to collect the amounts and dates, and Claude opens the tabs, reads each invoice, and builds the spreadsheet. Afterwards the user can pick the session up in the Claude desktop app to add files from their computer, or to import last month's budget and ask what's changed.